A school district's developer runs three Claude API tools, each in its own workspace: a lesson planner, a newsletter writer, and a bus-schedule helper. She configured generous caps on the first two, left the third untouched, and now plans capacity by adding the numbers together.

Two rules for workspace spend and rate limits on Claude Platform change her math. First, a workspace with no limits set is not unlimited: its limits match the organization's. The bus-schedule helper therefore has the organization's limits as its own. Second, organization-wide limits always apply, even if the workspace limits add up to more. The sum of her caps is not extra capacity.

She should plan from the organization's limits and use workspace limits to hold individual tools lower. For the helper, that means setting values at `platform.claude.com/spending/spend-limits` or `platform.claude.com/spending/rate-limits` in the Claude Console.